A paralegal who has just joined an in-house legal team inherits the job of watching vendor contracts that renew on their own. She wants to know what the team's tool covers before she relies on it.

The tool is the renewal-tracker skill in the commercial-legal plugin of Anthropic's claude-for-legal GitHub repository. It keeps a renewal register, a YAML file of contracts and the dates by which they must be cancelled, and it works in four modes. Mode 1 ingests a renewal handed off from a contract review. Mode 2 reports what is coming up. Mode 3 scans the CLM (the team's connected contract system) or e-signature tool to populate the register. Mode 4 reports cancellation windows that were missed.

Mode 2 is the default, and `--missed` selects Mode 4:

```
/commercial-legal:renewal-tracker
```

```
/commercial-legal:renewal-tracker --missed
```